**Application instructions in applying-brand-guidelines**

The `applying-brand-guidelines` example skill in Anthropic's claude-cookbooks repository gives Claude a numbered procedure for creating any document:

1. Start with brand colors and fonts.
2. Apply the appropriate template structure.
3. Include the logo on the first page or slide.
4. Use consistent formatting throughout.
5. Review against brand standards.
6. Ensure a professional appearance.